**Pretty sure Claude Managed Agents dropped everything older than the 5-series. We're on `claude-sonnet-4-6`, so are we locked out?**

You aren't. `claude-sonnet-4-6` is a supported model in Claude Managed Agents (beta), one of six from the 4-series. Four are Opus models: `claude-opus-4-8`, `claude-opus-4-7`, `claude-opus-4-6` and `claude-opus-4-5-20251101`. The remaining one is `claude-haiku-4-5-20251001`. Two of the IDs end in a date, so copy them exactly.

The model is set on the agent definition, as in this Python call:

```python
agent = client.beta.agents.create(
    name="Task Runner",
    model="claude-sonnet-4-6",
    tools=[{"type": "agent_toolset_20260401"}],
)
```